Requests that go through batch processing on the Claude API can't answer a tool call with a `"running"` result and supply the outcome later. The same holds when compaction on demand is in use. That answer-now, finish-later pattern, together with the `wait` tool that accompanies it, is the Messages API's async tools feature, and it's unavailable in both situations. Check for either feature before planning an agent around slow tools.